**A "test connection" button that fails**

A project-planning app lets customers connect an outside tool through an OAuth login, which the app stores for its agent. The developer adds a "test connection" button to the support console. Checking seems like a read, so the console runs with `roles/claude.viewer`, and the button returns HTTP 403.

On Claude Models on Google Cloud (Anthropic managed), the login is an MCP OAuth credential stored in a vault, the resource that holds credentials. Checking it uses this route:

```
POST /v1/vaults/{vault_id}/credentials/{credential_id}/mcp_oauth_validate
```

The route has its own Google Cloud IAM permission, `vaults.verify`. Only `get` and `list` permissions count as read-only, so Viewer doesn't have it, and `vaults.get` doesn't cover the check. The identity behind the button needs `roles/claude.user` or `roles/claude.admin`, granted on the Google Cloud project.